A pulmonologist designing a study to show that a new inhaled drug works is tempted to judge it by a lab value that is easy to collect. She wonders whether convenience is reason enough.

The NIH/FDA clinical protocol template, which ships with the clinical-trial-protocol skill in Anthropic's anthropics/healthcare repository, sets a standard for this choice. In a trial designed to establish efficacy, it says, the primary endpoint (the measurement on which the study's success is concluded) "should measure a clinically meaningful therapeutic effect or should have demonstrated ability to predict clinical benefit."

Her lab value qualifies only by one of those two routes: either it measures a clinically meaningful therapeutic effect, or it has demonstrated ability to predict clinical benefit. She records which route applies in the Justification for Endpoints column, where the template asks for a brief explanation of why the endpoint was chosen.